Observation and decision are kept apart in the Claude Cookbook's content moderation pipeline ("Content policy enforcement with Claude"). Whether an ad is blocked or approved is computed by a rule engine, while Claude's job at extraction time is only to report fields such as `ad_category` or `disclaimer_text`. The pipeline states that boundary to the model in the extractor's system prompt: "You extract facts. You decide nothing about policy; report only what you observe."